A startup founder asks whether a name is available and describes the product only as an "AI tool." That phrase says little about what is being sold. The `/ip-legal:clearance` skill, the trademark triage in the ip-legal plugin of Anthropic's claude-for-legal repository, handles vague descriptions such as "AI tool" or "platform" by telling Claude to push once, with this question:

> Give me the actual thing a customer sees — is it a consumer mobile app, enterprise API, physical product, service? The classes turn on this.

The classes are the international (Nice) classes that the goods or services are mapped to, and a trademark search runs across the relevant ones. The founder can answer in a sentence or two about what is actually sold or offered under the mark. The skill pushes a single time rather than repeatedly.